Option D in the respond mode of the takedown skill, part of Anthropic's claude-for-legal ip-legal plugin, is to ignore a received DMCA takedown, let it stand and raise the matter elsewhere. The skill says it fits when the harm is small, the recipient doesn't want the federal-jurisdiction admission that a counter-notice requires, and the recipient would rather deal with the sender separately. The content stays down. If the takedown was made in bad faith, the recipient may have a §512(f) misrepresentation claim to assert on their own schedule, which the skill calls "its own fight."